One URL in a tunneled OAuth setup for Claude Enterprise can point at a host that Claude cannot reach. Claude never opens a connection to it and uses it for validation alone, so an address that exists only on your network, like `https://sso.example.corp:8443`, works. It must be the `https://` identifier that the authorization server states in its metadata and tokens. On an MCP tunnel connector, that URL belongs in the **Issuer** field of **Tunnel OAuth configuration**.